**`PermissionRequest` hooks in Claude Code**

`PermissionRequest` hooks fire when Claude Code is about to ask you for permission. They also play a part in `-p` runs. In a `-p` run with no permission host, and outside `dontAsk` mode, a call that would prompt you is denied unless something approves it. A `PermissionRequest` hook is one of the things that can give that approval.